**Q: Which compaction style is safer for thinking blocks: keeping the newest turns verbatim, or swapping in a summary later from a background task?**

On Claude models with preserved thinking, both break in the same way. A thinking block stays valid only while the history before it is unchanged. Keep-tail compaction summarizes older turns and resends the newest ones as is, but their thinking was produced with the full history present, so the kept turns fail the check. Background compaction builds the summary off the critical path and inserts it later, so every turn produced above the swap point fails. Without the `compact-2026-09-04` beta, neither scheme has a client-side form that only appends to the conversation.